**What string selects Claude Fable 5.2?**

For the Claude API and every other platform except Amazon Bedrock, upgrading from Claude Fable 5.1 means replacing `"claude-fable-5-1"` in the code, shown here in Python:

```python
model = "claude-fable-5-2"
```

A find-and-replace with that string doesn't cover Amazon Bedrock. Requests there go to the `bedrock-runtime` endpoint, the only one serving Claude Fable 5.2, and identify the model by an inference profile ID such as `global.anthropic.claude-fable-5-2`.